# Glossary for planning Enterprise Frontier Safeguards

**Enterprise Frontier Safeguards (EFS).** A Claude Platform feature that is turned on per workspace in the Claude Console. It is in beta and is offered under the customer's agreement with Anthropic, for example the Internal use only terms, the Commercial Terms of Service and the Service Specific Terms.

**Protected health information (PHI).** Data that must stay out of any workspace using EFS. On Claude Platform, only organizations that don't process PHI gain EFS access by accepting the terms.

**Business Associate Agreement (BAA).** An agreement with Anthropic that HIPAA readiness requires. It doesn't cover EFS, which isn't a HIPAA-eligible service, and holding one doesn't relax the PHI restriction.

**Verification Portal.** The site at portal.anthropic.com where a customer confirms which of its organizations process no PHI. The confirmation is usually part of creating or linking an organization there.

**No-PHI record.** Anthropic's record of that confirmation. It bars PHI from the entire organization, so a dedicated workspace won't do and PHI workloads belong in an organization that doesn't get EFS. It also blocks the organization from turning on HIPAA readiness.

**Customer-owned storage.** A bucket in the customer's cloud account, planned for use with a single Anthropic organization. It can permanently turn on Access Transparency. The choice is partly reversible: the bucket can be changed or dropped, but dropping it takes the workspace off EFS.

**Human Review and Safety Cases.** Customer-owned storage requires Anthropic Human Review to be off. The customer's own people must then review Safety Cases.

**Access Transparency.** A record of access by Anthropic personnel to the data it covers.